An admin tool for a dog-walking service needs buttons to add, browse, inspect, edit and retire the grants that let pipelines reach Claude. The developer is mapping each button to a call.

The grants are Workload Identity Federation (WIF) federation rules, each binding an identity provider (issuer) to a service account. In the Claude Python SDK they live on `client.organization.federation.rules`, where `create(...)` adds one. Browsing and retiring look like this:

```python
client = anthropic.Anthropic()

rules = client.organization.federation.rules.list(
    issuer_id="fdis_01ABCDEFabcdef0123456789XY"
)
rule = client.organization.federation.rules.archive("fdrl_01ABCDEFabcdef0123456789XY")
```

The `issuer_id` filter is optional. Inspecting and editing map to HTTP: `GET` reads one rule and `POST` updates it, both on `/v1/organizations/federation_rules/{rule_id}`. Every call needs an `org:admin` OAuth token, and such callers can create or modify only rules scoped `workspace:developer` or `workspace:inference`.